A smart-home company runs its voice assistant on Claude Haiku 5.5 with reasoning switched off. A developer decides that harder commands deserve more work and raises the effort level for those messages in the middle of a conversation. The Claude API responds with a 400.

Two rules govern this setting on Claude Haiku 5.5:

```
thinking: {type: "disabled"}
```

First, the model accepts it only when `effort` is `high` or below, and returns a 400 at `xhigh` or `max`. Second, a per-message effort change with thinking off also returns a 400, and that is the rule the developer ran into. While thinking stays disabled, the assistant should pick one effort level of `high` or lower and leave it unchanged from message to message.